The moment a delete call succeeds, a Slack bot at a wind-farm maintenance company posts "everything wiped" to the ops team. The developer wonders whether that wording is accurate for channels cleared from Claude.

It overstates things. When the Claude Tag API (beta, Claude Enterprise organizations only) confirms a channel removal, two things are gone at once: the channel's settings and its Bundle attachments. The rest of the deleted data, such as sessions, transcripts, memory, routines, and published artifacts, is deleted in the background.

The Bundles aren't part of the removal at all. Only the channel's attachments go, while each Bundle and its contents stay. A truer message would read "settings and Bundle attachments removed; remaining deletion continues in the background." Some related data, such as workspace notes that Claude saved from the channel, can also remain.